**Billing and rate limits for a `compaction` request**

A request with the `compaction` parameter triggers a summarization call on the Claude Messages API:

```json
{
  "compaction": {"type": "summarize"}
}
```

This is on-demand compaction, a beta feature that needs the `compact-2026-09-04` header. The summarization call gets no special treatment: it is billed like any other request, and it counts against rate limits in the same way. The response holds a signed `compaction` block, which later requests send back in place of the summarized messages. Sending it back adds no compaction cost.